**The interpreter for dynamic workflow scripts**

An interpreter restricts the scripts that agents write under dynamic workflows (beta) on a self-hosted Claude Managed Agents server. It keeps a script from reaching six things: files, the network, other programs, environment variables, credentials and other sessions. The script itself, which starts many agents and combines their results, runs inside the server's own process, and no other agent-written code does. Note the limit of this protection: there is no sandbox around the interpreter.